**Missing `evaluated_permission` on Managed Agents custom tool events**

A client may find that `agent.custom_tool_use` events, which ask your application to run a custom tool, arrive without `evaluated_permission`. This happens with Claude Managed Agents on Amazon Bedrock, and on a self-hosted Claude Managed Agents server, when none of the agent's custom tools declares a policy. Declaring one on a single custom tool of that agent is the minimum needed. Add the field beside that tool's `input_schema`; its name is `permission_policy`:

```json
"permission_policy": { "type": "auto" }
```